**Which accounts can use a Claude Haiku 5.5 thinking block**

A thinking block is the content block that carries a model's reasoning in a Messages API response. On Claude Haiku 5.5, such a block works in two places only: the account that produced it, and any account linked to that one. Code that saves conversations and sends them again later should route each conversation through its producing account so that the thinking blocks remain usable.